An internal dashboard at a car-wash chain has a box where managers type a dollar limit for an agent job. The developer's first draft passes a value like `40.00` straight into the request.

That value needs converting. In a Claude Managed Agents session budget (a hard spend cap, beta header `managed-agents-2026-04-01`), `max_list_cost.amount` counts minor units, meaning cents, and is written as an integer string: digits in quotes, with no decimal point. `"2500"` is $25.00 and `"4000"` is $40.00.

For a $40.00 limit, the body of `POST https://api.anthropic.com/v1/sessions` includes:

```json
"budget": {
  "type": "limit",
  "max_list_cost": { "amount": "4000", "currency": "USD" }
}
```

The dashboard should multiply dollars by 100 and send the result as a string. Sending `"40"` would set a cap of 40 cents. The cap is list-priced, accepts USD only, and can be added only when the session is created.